An engineer at a recruiting firm writes to Claude, "I need the Zoom SDK thing for our interviews." What she actually wants is software that records each interview call. The product she named may not be the one that fits the job.

The Zoom plugin's `start` skill, in the anthropics/knowledge-work-plugins repository, handles this in a set order. First, it tells Claude to classify the request by job-to-be-done, meaning the outcome the person needs, and not by product name alone. Second, Claude routes the request into the right implementation skill; for a recorder, that is `build-zoom-bot`. Third, product-specific Zoom references are pulled in only after the route is clear. Her mention of an SDK therefore does not settle the matter by itself, and the detailed reference material waits until the recording job has determined the path.